Marcus builds front-end prototypes on a Mac. His agent is supposed to start the project's development server and then request a page from it, but inside the sandbox the server can't open its port. The setting he needs is `allowLocalBinding` in the Python Agent SDK's `SandboxNetworkConfig`, the dictionary under the sandbox's `network` key. It is a `bool` that defaults to `False`. On macOS, setting it to `True` lets sandboxed processes such as dev servers listen on ports and connect to localhost.

```python
from claude_agent_sdk import ClaudeAgentOptions

options = ClaudeAgentOptions(
    sandbox={
        "enabled": True,
        "network": {"allowLocalBinding": True},
    }
)
```

Like the other network settings, it applies to sandboxed Bash commands when `enabled` is `True`. Marcus passes `options` to `query()`, and both the server and the localhost check are permitted.